**Sorting Security posture timestamps**

*RFC 3339 in UTC sorts fine as plain text, right? I planned to string-compare `evaluated_at` across Compliance API Security posture responses.*

Parse them first. A time in a Security posture results response has either six fractional digits or none, so two timestamps may not share the same layout. Consider these values:

```
2027-02-09T09:00:02Z
2027-02-09T09:00:02.417305Z
```

The first is the earlier moment, yet an ASCII string comparison places it later, because `Z` sorts after `.`. Convert each value to your language's date-time type and compare those. Make sure the parser accepts both forms. The rule applies to times throughout the response, including `evaluated_at` at the top level and `attested_at` inside a control's `attestation` object.